"Can we say yes yet?" asks a sales rep at a grant-writing software company. A nonprofit client wants to hear that its prompts are no longer retained, and engineering has just reported that the test call went through.

A passing test shows only that zero data retention (ZDR) access is on for the company's Claude Platform setup. Two steps follow, in order. First, the company marks each eligible end customer on their user profile. Then it moves their traffic to the workspace with ZDR.

The rep can tell the nonprofit that ZDR applies only when all four of these are true:

1. Access is on.
2. The company has recorded that the nonprofit is eligible.
3. The nonprofit is marked.
4. Its traffic has been moved.

Until the last one is done, the rep has to wait.